**Q: Aren't plugins and connectors just two names for the same thing? Our agency runs a search tool and I can't tell which one I need in Claude for Government.**

They are different things, and for the search tool you want a connector. In Claude for Government, a connector gives Claude access to another service, and a search tool that your agency runs is a typical case.

A plugin is a package that changes how Claude works. It can add skills, slash commands and sub-agents. It can also carry hooks, which run automatically at defined points in a session, and it can declare MCP servers of its own. Administrators add the two on separate cards under **Settings > Config** in the admin portal: **Connectors** for the first, **Plugins** for the second.